The MIT-CMU License (HPND) text that Anthropic's anthropics/skills repository reproduces for Pillow 11.3.0 in THIRD_PARTY_NOTICES.md ends with a warranty disclaimer and an exclusion of liability. Secret Labs AB and the author disclaim all warranties regarding the software, including all implied warranties of merchantability and fitness. The license also states that they are not liable for special, indirect or consequential damages, or for any damages resulting from loss of use, data or profits, arising out of or in connection with the use or performance of the software.